Every Claude for Government tenant, which is an agency's deployment, should have at least two people serving as tenant administrators. To confirm who currently holds that role, a tenant administrator switches to the tenant view in the web portal and opens Settings, where the list of these administrators appears on the Admins page.